Linking a set of tool calls to the conversation that led to them is a common logging need for an AI security server, the verdict service that Claude Enterprise organizations run for Inference hooks. Joining on the per-request identifier fails: a tool call frame gets a separate, opaque `request_id` that differs from the prompt frame's and shouldn't be parsed for meaning. The value the two frames have in common, provided it is set, is `session_id`.